**Blank thinking block ahead of my tool call?**

*My Claude Messages API response has a block with `"thinking": ""` sitting before the tool call. Did something break?*

That shape is valid. A response that calls a tool can include a thinking block ahead of the `tool_use` block, which is the tool call itself, and that thinking block can have empty text plus a `signature`. Here is the `content` of an example response from `claude-opus-5-6`:

```json
[
  { "type": "thinking", "thinking": "", "signature": "EosnCkYICxIMMb3L" },
  {
    "type": "tool_use",
    "id": "toolu_01T1x1fJ34qAmk2tNTrN7Up6",
    "name": "get_weather",
    "input": { "city": "San Francisco" }
  }
]
```

In that exchange the model thought, called the tool, and stopped. Hold on to the thinking block: it has to go back in your next request during tool use, empty text and all.